**Getting faster output from Claude Opus 5.5**

When Claude Opus 5.5 needs to produce its output more quickly on the Claude API, the request can ask for a faster speed. With the Anthropic Python SDK that means passing this pair of arguments:

```python
speed="fast", betas=["fast-mode-2026-02-01"]
```

The `speed` parameter carries the choice, and the `betas` list names the beta that accompanies it. The option does not extend to Claude Sonnet 5.5 or Claude Haiku 5.5: among these three models it is limited to Opus 5.5. The feature is called fast mode.